**Q: New here. What is Claude Fable 5.1 meant for, what do I put as the model name, and is there any catch?**

Claude Fable 5.1 launched on September 1, 2026 as the successor to Claude Fable 5, aimed at long-running agentic coding, knowledge work, and research. Its model ID is `claude-fable-5-1`.

At launch it was available in five places: the Claude API, Claude in Amazon Bedrock, Claude Platform on AWS, Claude Models on Google Cloud (Google managed), and Claude in Microsoft Foundry.

The condition to know about concerns data retention. Like Claude Fable 5, Claude Fable 5.1 requires 30-day data retention, and it isn't available under zero data retention unless Anthropic expressly authorizes it.